**Same question, different lead-in**

Two users can ask a weather assistant built on Claude Sonnet 5.6 the same thing and get differently phrased explanations ahead of the tool call. One might read "I'll help you check the current weather and time in San Francisco." and the other something else. Claude models vary how they describe their actions, and the description exists so that people can follow along. In the Messages API it arrives as a `text` block, often placed before the `tool_use` block that holds the call. Show it as normal assistant output, and keep program logic independent of its wording or layout.